**Q: I heard the aia-generation intake asks whether our data gets sent out to an outside model API. Does it, and what else does it want to know about data?**

It does. Under "Inputs and data," the `aia-generation` skill in Anthropic's claude-for-legal `ai-governance-legal` plugin asks where input data goes and whether it leaves the perimeter to a third-party model API. Three other questions accompany it. One asks what data the AI takes in. Another asks whether that includes personal data and, if so, whose. The last asks whether the model was trained on data from your company or is a foundation model with no company-specific training. These questions are part of Step 2, the conversational intake that precedes drafting the AI impact assessment.